# The Triage Document Produced by `/demand-received`

When the `/demand-received` skill in Anthropic's claude-for-legal repository (litigation-legal plugin) finishes reviewing an inbound demand letter, it writes one file, where `[slug]` identifies the inbound item:

```
~/.claude/plugins/config/claude-for-legal/litigation-legal/inbound/[slug]/triage.md
```

A work-product header set by the plugin config comes first. The body then moves through the demand, facts alleged, legal basis cited, threats, the portfolio cross-check, the merit assessment, response options, deadlines and immediate actions.

Two notices frame that content. The first concerns privilege inheritance. Because the triage records a first-pass merit read and response posture, those analyses are attorney-client and/or work-product material, and circulating the file outside the privilege circle can waive protection over the document and the reasoning in it. The template names three examples: forwarding it to the business lead without marking, sharing it with the counterparty, and attaching it to an insurance tender without scrubbing.

The second notice reads "READ FOR TRIAGE, NOT OPINION." The file is an intake scan and options analysis rather than a legal merit opinion, and counsel owns every merit call. The triage rating (substantial, debatable, weak or frivolous) and the recommendation of option A, B, C or D each carry an `[SME VERIFY]` flag asking counsel to confirm. Each cited authority is flagged `[SME VERIFY: applicability / currency / jurisdiction]`.

The document ends with a five-item checklist of immediate actions. It records whether a legal hold was issued, and if not, directs the user to run `/legal-hold [slug] --issue`. It also records whether a matter was created in the log, which counsel was assigned, whether insurance was tendered, and any internal escalation to the GC, CFO or business lead.